The system prompt of Claude Sonnet 5.5, meaning the prompt that the model uses on claude.ai and in the Claude apps, is public. Its text is posted among the Claude Platform release notes at https://platform.claude.com/docs/en/release-notes/system-prompts/claude-sonnet-5-5. The page is described as covering those two surfaces, claude.ai and the Claude apps, and it is specific to Claude Sonnet 5.5.